A chief engineer must approve a bracket design. The memo gives two totals and a footnote saying the result depends on priorities. He cannot tell whether a small shift or a huge one would reverse it.

The trade-study-report skill in the Claude for Manufacturing plugin tells Claude to name the specific weighting at which the winner of a trade study (a weighted comparison of options) flips. It wants actual numbers, and rejects the vague caveat "the ranking is sensitive to weighting." Its example:

> "Option A wins at the stated weighting — cost 30%, mass 25%. It also wins everywhere cost stays above 27%. Below that, Option B takes it. The two are separated by 0.03 on the weighted total at the stated weighting, which is inside the flip zone, not clear of it."

Bare totals such as "Option A wins, 6.8 to 6.5" tell a reviewer nothing about how much to trust the result.